An Owner has just handed a fresh token to the developer at a sailing-supplies store, whose Docker Compose install pointed Claude's parts-lookup connection at the wrong place. She has removed the saved hostname and needs to pass the token in.

The token is a setup token for the correct Claude Enterprise MCP tunnel, and her server certificate is one that the setup component issues. Immediately after removing `data/tunnel-domain` on the first host, she runs this from the deployment directory and pastes the token at the prompt:

```bash
(
  printf 'Setup token: '; read -rs API_TOKEN; echo
  export API_TOKEN
  docker compose run --rm -T -e API_TOKEN setup </dev/null
)
```

Setup writes its certificate authority (CA) and the proxy's server certificate to `data/`, and keeps a CA that it finds there. The log ends with `init completed successfully`. On a research preview tunnel, release 3.0.0 or later is required.